Priya runs IT for an architecture firm and built an MCP server so that Claude can find meeting rooms. She added `if` checks for every bad response she could think of. One morning the company's booking API stopped answering, and Claude received only this:

```plaintext
Error executing tool find_available_rooms
```

Her checks never ran, because an `if` statement needs a response to inspect, and none had arrived. In that situation the library that makes the API call raises an exception of its own. With version 2 of the MCP Python SDK, a tool's error message reaches Claude when the tool raises `ToolError`. The library's exception is a different type, so Claude gets no explanation and can only guess at the cause. Priya's fix is to catch that exception in the tool's function and raise a `ToolError` carrying her own message.